**The Datadog Connector for Claude: An Overview**

Datadog is one of the listings on Claude's marketplace at claude.com. Its stated purpose fits in one line: "Debug and resolve issues using Datadog telemetry." The connector lets a user analyze, investigate and act on Datadog telemetry directly from Claude, using natural language. Telemetry here means the operational data that the connector's tools are named for, such as logs, events, metrics and traces.

The listing describes three kinds of use. The first is asking questions about production applications. The second is working on problems in critical services, which the listing breaks into three actions: identifying issues, visualizing them and remediating them. The third is running agentic loops, which the listing offers as a way to "continue to maintain good observability and service management posture." The first two uses address a particular question or fault, while the third concerns keeping up a standard over time.

The connector lists 24 tools. Judged by their names, they fall into these areas:

| Area | Tools listed |
|---|---|
| Logs | 2 |
| Events | 2 |
| Metrics | 3 |
| Monitors | 1 |
| Traces and spans | 3 |
| Incidents | 2 |
| Hosts | 1 |
| Services and service dependencies | 2 |
| Dashboards | 1 |
| Notebooks | 4 |
| RUM events | 2 |
| MCP feedback | 1 |

Notebooks have the most tools, with four, followed by metrics and by traces and spans, with three each. The marketplace page presents the tools by name only and carries an "Add to Claude" link.